A university lab has a mixed fleet: researchers on Macs, administrators on Windows, and a few graduate students on Linux workstations. Some machines got Claude Desktop long ago and were never updated. Noor, the lab's technician, must decide which are ready for Monday's launch.

The lab is deploying Claude Desktop 3P, which sends model requests to its own inference provider, with settings hosted in the Enterprise Admin Console. Before the first user signs in, every device must run the latest Claude Desktop release on macOS, Windows, or Linux, where the app is in beta. Noor therefore updates the old installations and tells the Linux users about the beta status. Devices must also be able to reach the required hosts: those on the Claude Desktop firewall rules list, plus `api.anthropic.com` at every launch and while the app runs, and additional hosts such as `claude.ai` at sign-in.